**Missing files, refused inputs and re-runs in `modernize-verify`**

The fresh-input check of `modernize-verify` in the Code Modernization plugin runs legacy and new code on inputs development did not use, and it covers three special cases. If a side legitimately writes no file, Claude saves an empty one so a person can approve the difference. If the legacy refuses an input, Claude finds out why by running its loader by hand, leaves the input out, and lists it in `leftOut` with the reason. On a re-run, Claude keeps `fresh-cases.json` and any `approvedDifference` a person added, and adds new inputs.